The release, the namespace, and the certificates' Secret share one name on a new Helm install of the Claude Enterprise MCP tunnel stack. You apply the name that you chose, for example `mcp-tunnel-3`, to the release and the namespace, and the Secret takes it as well. Use that name in place of `mcp-tunnel` for the new install only. Do the setup in a new directory, which leaves the existing install with its own `values.yaml` and `rendered.yaml`.